**New here. What is the "local-sessions index" error in the Compliance API telling me? I only asked for a list.**

It tells you that session listings are briefly unavailable. Local sessions are the ones that run on users' machines, and the Compliance API's local session endpoints can answer with a 503 of type `overloaded_error` and this message:

```text
The local-sessions index is temporarily unavailable. Try again shortly.
```

The cause is load or a backend condition, and it is transient. Retry with exponential backoff, starting at 1 second and doubling up to 60 seconds. If you were paging through results, leave your `page` cursor where it was, because the failed call returned nothing. Should the error recur across runs, contact your Anthropic representative with the `request-id` response header.